# Worked example: pricing a move from Claude Fable 5.1 to Claude Fable 5.2

A team on the Claude API wants to compare costs before changing its model ID from `claude-fable-5-1` to `claude-fable-5-2`. The rates, in USD per million tokens, are as follows:

| Token type | Claude Fable 5.1 | Claude Fable 5.2 |
|---|---|---|
| Input | $10 | $8 |
| Output | $50 | $40 |
| Prompt cache read | $0.25 | $0.20 |

Claude Mythos 5.1 is priced like the first column and Claude Mythos 5.2 like the second.

Suppose one batch of work is billed for 2 million input tokens, 0.5 million output tokens, and 10 million cache read tokens. Counting only those three categories and holding the volumes equal:

- Claude Fable 5.1 costs (2 × $10) + (0.5 × $50) + (10 × $0.25) = $47.50.
- Claude Fable 5.2 costs (2 × $8) + (0.5 × $40) + (10 × $0.20) = $38.00.

The difference is $9.50, or 20 percent.

Three other facts belong in the plan. For request size, Claude Fable 5.2 has a context window of 1M tokens by default, and a single request can produce as many as 128k output tokens. For thinking depth, the effort parameter sets how deeply the model thinks; it supports all five levels and defaults to `high`, the same as on Claude Fable 5.1. For throughput, traffic moved to Claude Fable 5.2 counts against that model's own rate limit rather than the one Claude Fable 5.1 and Claude Fable 5 share. A Mythos upgrade wouldn't behave that way, since Claude Mythos 5.2 shares a combined limit with Claude Mythos 5.1 and Claude Mythos 5.